A company might run Claude as a coding helper for its staff and also sell a Claude-based product to outside users. Before it links cloud accounts to its Anthropic organization in the Verification Portal, those two workloads should sit in different accounts. The staff tooling counts as internal use, and the product that outsiders use counts as customer use.